A connector action that requires someone's approval no longer ends in a refusal from Claude in Slack. Since October 14, 2026, Claude asks the person whose approval is needed, privately and within the thread, while everyone else sees only that it is waiting on that person. The prompt is a card with two choices, Allow once and Deny, and Anthropic added it in the Claude Tag release that also brought Slack Connect channel support in beta.